**`terraform plan -refresh-only` and a federation rule's `workspace_ids`**

`terraform plan -refresh-only` shows a workspace added to a federation rule's `workspace_ids` attribute by someone working outside Terraform. The Anthropic Terraform provider does nothing about such an addition, so the rule stays enabled in that workspace, and a plain `terraform plan` reports no changes. The next `terraform apply` saves the new list in state, after which no plan shows the change. The Compliance API records the change and who made it.

```bash
terraform plan -refresh-only
```